**Swapping `claude-fable-5-1` for `claude-fable-5-2`**

`claude-fable-5-2` replaces `claude-fable-5-1` as the model ID when Messages API code moves from Claude Fable 5.1 to Claude Fable 5.2. In Python the edit is one line:

```python
model = "claude-fable-5-1"  # Before
model = "claude-fable-5-2"  # After
```

That ID is valid on all platforms but one. Amazon Bedrock takes an inference profile ID instead, for example `global.anthropic.claude-fable-5-2`, and serves the model through the `bedrock-runtime` endpoint alone.